Kwame registered a brand-new sandbox login for his project-tracking connector and considers the job finished. When he signs in to check it, the account has no projects, no tasks, and nothing to search.

An empty account is a poor fit for Verified review in the Claude connectors directory. That review includes a hands-on test, and when the connector needs sign-in, a reviewer emails to ask for test access. Reviewers need sample data so they can exercise real functionality in three ways:

- listing real records
- searching real data
- running write tools against real resources

Kwame fills the sandbox with sample projects and tasks that his list, search, and update tools can act on. He uses sample data in a test account instead of a real customer's account, and he keeps the credentials out of the developer portal.